Each time a learner opens a language-practice app, the tutor has forgotten which verb tenses they struggled with last week. The developer currently pastes hand-kept notes into every new chat.

The memory tool in the Messages API lets Claude store and read information across conversations in a directory of memory files. Claude can record the troublesome tenses during one lesson and read them back in the next.

The developer does not have to implement the whole exchange. Memory tool helpers in the SDKs handle the memory tool's interface and the tool-use loop, the cycle of running a tool call and returning its result to Claude. The app's code supplies only the storage where the memory files are kept.